Hiro's session list in his editor had grown long, but he avoided tidying it because he might want an old conversation back.

The Claude Code extension for VS Code addressed this in version 2.1.257 (September 1, 2026), which changed "Delete session" to "Archive session". Archived sessions move to a collapsible "Archived sessions" group at the bottom of the list, and an Unarchive action brings one back.

The same release brought other VS Code changes:

- A model pill in the input footer shows the current model and opens the model picker, with an Effort row and a "More models" page.
- The command menu gained output style selection, including custom styles.
- The action menu began listing slash commands in a filterable "Slash commands" dialog instead of inline; picking one runs it.